**Q: For the browser `zoom` action in the Claude Messages API, the region is x, y, width, height, correct?**

No. In `BrowserZoomInput`, the required `region` field is written `[x0, y0, x1, y1]`, in viewport pixels: two x positions and two y positions rather than a width and a height. The array must contain exactly four numbers (`minItems` and `maxItems` are both 4).

```json
{"region": [100, 200, 400, 350]}
```

The object has one other field, `tab_id`, an optional string or null that names the browser tab to act on. The example above leaves it out, and when `tab_id` is omitted the zoom applies to the active tab.